Address lookups in a food-delivery zone planner take milliseconds, yet workers wait minutes for them, and the answers go out in bursts. The client collects requests and handles them only after the session says it needs input.

That signal comes late during a dynamic workflow run in Claude Managed Agents (beta), where the agent spreads many-piece work over parallel threads. While the run's other threads are working, the session stays `running` and sends no `session.status_idle`. An idle with `requires_action` appears only when no thread is working and one is waiting on your client.

Trigger the handler on the tool-use event itself as it arrives on the session's stream: `agent.tool_use`, `agent.mcp_tool_use`, or `agent.custom_tool_use`. For the planner's address tool, that means running the lookup on `agent.custom_tool_use` and replying right away with its `custom_tool_use_id`.